Acceptance of the preserved-thinking binding object on the Claude API hinges on how the request configures thinking. A developer wondering whether the object can stay in a request after a mid-conversation model switch should look at the `thinking` type being sent. For any model that runs the check on replayed thinking blocks, the type that permits the object is `adaptive`. The object in question is `block_binding`, and it travels with its beta header.